An operations lead at a growing logistics firm is planning an internal script to handle who has access to each team's workspace. Before writing anything, she wants to know which actions the API offers for that job and where they live.

The Claude API groups these actions in its organization Workspace Members resource, which has five operations: List Workspace Members, Create Workspace Member, Get Workspace Member, Update Workspace Member and Delete Workspace Member. Every one of them sits under the same base path:

```
/v1/organizations/workspaces/{workspace_id}/members
```

List and Create use that path as written. Get, Update and Delete append `/{user_id}` to it, because they concern one particular person. Her script therefore needs a workspace ID for all five calls, and a user ID for three of them.